**Q: I came across something called Claude for Manufacturing. What is it, and what kind of factory work does it cover?**

Claude for Manufacturing is an Anthropic plugin kept in the `claude-plugins-official` repository on GitHub. It gives Claude a set of skills for everyday plant work: quoting make-to-order jobs, writing nonconformances and 8Ds (structured problem-solving reports), diagnosing breakdowns, and reporting the morning numbers. Underneath all of these sits one dataset, joined together from the systems and exports that the plant already has. The plugin is published as a reference implementation, provided AS IS and not actively maintained or monitored.